# Match the feature to the release: a self-test on the Anthropic PHP SDK

For each situation, name the earliest version of the Anthropic PHP SDK that fits, then check the answer.

**1. A Claude Enterprise organization wants to call Claude Tag endpoints from PHP.**
Answer: 1.3.0. That release, dated 2026-10-23, added Claude Tag endpoints for Claude Enterprise organizations.

**2. The same team wants `reply_mode` in Claude Tag Slack channel settings.**
Answer: 1.8.0 (2026-11-10), which also brought Claude Tag metrics to the analytics summaries and users reports.

**3. A script has to set the instructions of a Claude Tag Bundle and read them back.**
Answer: 1.9.0 (2026-11-16). Update Bundle is the operation that sets the instructions, and from this release they are returned on Bundle.

**4. An app on the Foundry client needs files and skills.**
Answer: 1.5.0 (2026-11-04), which added both to that client.

**5. A service wants User Profiles in their generally available form, and also user profile enforcement events.**
Answer: 0.61.0. General availability came in 0.60.0, while organization webhook endpoints and the enforcement events came in 0.61.0. Both releases are dated 2026-10-20.

**6. That service then needs enforcement status, actions and a filter on user profiles.**
Answer: 1.1.0 (2026-10-21).

**7. An organization webhook endpoint must accept `user_profile.program_status_updated`.**
Answer: 1.7.0 (2026-11-09), the release that added the event and allowed it on those endpoints.